**Single values across Claude Code managed settings files**

A single value, such as `"model": "opus"` or `"cleanupPeriodDays": 7`, follows a replacement rule when two Claude Code managed settings files both set it: the value from the later file wins. The files in question are `managed-settings.json`, which merges first, and the `*.json` files in `managed-settings.d/`, which merge afterward in alphabetical order. If `20-security.json` contains the following, its values replace whatever `managed-settings.json` or `10-telemetry.json` set for the same keys:

```json
{
  "model": "opus",
  "cleanupPeriodDays": 7
}
```